Custom tools in Claude Managed Agents (beta) are tools that your application runs. Their default permission policy is `always_allow`, which passes every call to your application without a check. The recommended policy is `auto`, under which the server evaluates each call. Use `always_ask`, which holds calls for approval, if you cannot undo the tool's effects or if relayed end-user text alone should not make it run. Since execution happens in your application, it should run only the calls that are allowed.